**A code reviewer wrote "why not use the tool runner?" on my Claude tool-calling PR. What is that, and which of my code would it replace?**

The tool runner is an abstraction in the Claude SDK that automatically handles three parts of tool use: the agentic loop, error wrapping, and type safety. The agentic loop is the repeated cycle in which Claude responds with tool calls, the tools run, and their results go back to Claude.

Without the runner, your code works directly with the Messages API. It detects a `stop_reason` of `tool_use`, parses each `tool_use` block, runs the calls, and returns `tool_result` blocks matched by `tool_use_id`, with `is_error: true` on failures. If your PR consists mostly of that loop and its error handling, the reviewer is pointing to an SDK feature that covers it.